A mobile game studio is trialing three AI coding assistants at once: Claude Code, Copilot and Cursor. So far the tools lead has only a survey of developer opinions, and the studio head has asked for measured data before choosing.

For the Claude Code side of that comparison, the Claude Code Analytics API supplies exportable figures. Comparing Claude Code with other AI coding tools such as Copilot and Cursor is one of its common uses. Each daily record carries `num_sessions`, `lines_of_code.added`, `lines_of_code.removed`, `commits_by_claude_code`, `pull_requests_by_claude_code`, accepted and rejected counts per tool, and an estimated cost in US cents per model.

The lead authenticates with a Console Admin API key, requests `/v1/organizations/usage_report/claude_code` once for each trial day with `starting_at`, and places the results beside whatever figures the studio has for the other assistants. The export covers Claude Code usage on the Claude API only.